**Q: My understanding is that the Daily brief Slack bot can only see channels I invite it to. Do I have that right, and how do I set it up?**

That is correct: in Anthropic's Daily brief quickstart for Claude Managed Agents, those invitations are the bot's only access. You create the Slack app from a link in the README that encodes `slack/manifest.yaml`, which requests two bot scopes, `channels:history` and `chat:write`, and then you install it to your workspace. Next, copy the Bot User OAuth Token, which looks like `xoxb-...`, from the OAuth & Permissions page, because setup uses it. Then run this in each channel the bot should read and also in the channel it should post to:

```
/invite @Daily brief
```